**How a staging server can remove your files**

A staging environment built from a copy of your database can delete files that belong to your main self-hosted Claude Managed Agents deployment. The same holds for any server running on such a copy. The safeguard is to limit who can reach the storage where the Files API (preview) keeps file contents: only the deployment that owns the file store should have access to it.